**Error reference: "the configured credentials belong to organization"**

```text
the configured credentials belong to organization 11111111-..., but the
provider is pinned to organization_id = 00000000-...; refusing to plan or
apply. Use credentials for that organization or update organization_id
```

The Anthropic Terraform provider prints this error when its credential and the provider block's `organization_id` point at different organizations. The comparison runs ahead of any plan or apply, so nothing has been planned or applied when the message appears. The first ID is the credential's organization and the second is the pinned one. Resolve it by supplying credentials for the pinned organization or by changing `organization_id`.